**We set up the model router for our Admins, but the compliance record says `enabled: false`. Did the change fail, or is this a bug in the feed?**

Most likely neither. In an `org_model_router_updated` activity from the Compliance API (`GET /v1/compliance/activities`), which tracks the model router for unified Chat and Cowork, built-in roles have their own optional fields. `enabled_for_admins` tells you whether the router is now selected for the built-in Admin role. `enabled_for_owners` does that job for the built-in Owner and Primary Owner roles. Whenever one of these is selected, `enabled` is false. Your record should therefore show `enabled_for_admins: true`. A null in either field doesn't mean off. It means the update left that selection unchanged.